**Can I talk to Claude Code out loud on my phone instead of thumb-typing?**

You can start a voice call from a Claude Code session in the Claude app for iOS or Android, as long as the button for it shows up. Look in the message box while it's empty: the voice button sits beside the microphone. Tap the voice button itself to begin the call, since it's a separate control from the microphone next to it. Check before you type anything, because the empty box is where it appears, and keep in mind that you may not see it there at all.